**I'm wiring up an HTTP client by hand. Which headers does the generated file metadata call in the Compliance API take, and is `x-api-key` mandatory?**

The Claude Compliance API endpoint `GET /v1/compliance/apps/chats/generated-files/{claude_gen_file_id}`, which returns metadata for a file the assistant created via tool use, lists two headers. One is `anthropic-version`, a string. The other is `x-api-key`, also a string, and it is optional, so no, it is not mandatory. The reference curl request leaves `x-api-key` out: it sends `anthropic-version: 2026-10-21` and supplies the compliance API key in an `Authorization: Bearer` header.